Claude Platform's Access Transparency feature keeps an audit trail of the times Anthropic personnel look at an organization's data. Once it is enabled, every human view of retained covered content by an Anthropic employee adds an `anthropic_access` activity to that organization's Compliance API Activity Feed. Covered content means prompts and responses sent through the Claude Messages API or Claude Code sessions, subject to eligibility lists and exclusions. The feature is offered to eligible customers only.